Tomás consults for three clients and wants to reuse one script that reports which employees each company add-on is intended for. The first client has a Claude Enterprise organization, the second builds applications through a Claude Console organization, and the third is on Claude Enterprise with HIPAA readiness already turned on.

His script depends on the Plugins API, for example `GET /v1/organizations/plugins/{plugin_id}/installation_settings`, and he can run it for the first client alone. The Plugins API is offered to Claude Enterprise organizations only. Claude Platform (Claude Console) organizations cannot use it, which rules out the second client. Organizations with HIPAA readiness enabled cannot use it either, which rules out the third.

Before deploying the script anywhere new, Tomás should confirm two things: the organization is on Claude Enterprise, and HIPAA readiness is not enabled for it.